**Counting network proxy refusals for a command**

When a sandboxed command finished in the foreground on Claude Code v2.1.307 through v2.1.311, the OpenTelemetry event `claude_code.safety_event` could report how many distinct connections or requests from that command the sandbox's network proxy refused. The number is exported as a string, between `"0"` and `"20"`, in `sandbox_violation_count`. Whether the session had sandboxing turned on is a separate string, `"true"` or `"false"`, held in `sandbox_enabled`. Claude Code stopped sending the event in v2.1.312.